**`permissions.disableBypassPermissionsMode` and `permissions.disableAutoMode`**

These two Claude Code settings each prevent a permission mode from being used. `permissions.disableBypassPermissionsMode` set to `"disable"` blocks `bypassPermissions` mode, and `permissions.disableAutoMode` set to `"disable"` blocks `auto` mode. Both are most useful in managed settings, where they can't be overridden.

```json
{
  "permissions": {
    "disableBypassPermissionsMode": "disable",
    "disableAutoMode": "disable"
  }
}
```